# Spending a little above a Claude Console limit

A Workspace in the Claude Console can show spending slightly above its configured spend limit after a large asynchronous job. Many requests being processed concurrently and at high throughput can carry usage a little past the configured amount. This small overshoot is a known limitation of the Message Batches API, the Claude Platform feature that processes many Messages requests together.